Stuck behind a third-party wrapper that rejects unknown options, a level-design assistant for a game studio cannot pass the setting that would clear its 400 errors about earlier reasoning.

With preserved thinking on the Claude API, the usual recovery is `prefix_mismatch_behavior: "drop_block"`. Remove the invalid thinking by hand in three cases instead: the setting cannot be sent, as here; thinking is off; or you removed a secret, personal data or injected text, since `"drop_block"` leaves that thinking in the stored history.

Strip the block that the error names, along with every later `thinking` and `redacted_thinking` block, and keep them out of future requests. One exception widens the cut: if the history holds `role: "system"` messages, or two messages of the same role in a row, strip every such block.